**The `/` command menu and its Slash commands entry**

The command menu of the Claude Code VS Code extension opens when you type `/` in the prompt box. From it you run a command or change how Claude Code is set up. Any entry showing a terminal icon opens in VS Code's integrated terminal. The **Slash commands** entry, which requires extension v2.1.257 or later, lets you browse, filter and run commands such as `/usage` or `/remote-control`.